**I have a nagging feeling we've got ex-employees or old admins still lurking in Claude, and maybe people skipping SSO. What would show me that?**

Silverfort looks for those risks. Using the Claude Compliance API, it maps Claude identities and activity into its unified identity graph, which helps security teams investigate access. The risks it surfaces include dormant privileged users, incomplete offboarding, SSO bypass, public artifacts, exposed tunnel secrets, and ungoverned MCP servers.

The Compliance API, which supplies Claude activity to security platforms like Silverfort, is available to Claude Enterprise plans and Claude Platform customers. On Claude Enterprise, your Primary Owner has to enable it from Organization settings > API.